A self-hosted fallback copy of the Zoom Video SDK script is one remedy the Zoom plugin's troubleshooting guide suggests when `source.zoom.us` is blocked. The guide attaches two conditions: mirroring must be permitted, and the copy's version must be kept in sync with the SDK being targeted. Its example downloads version 2.3.12 and loads it with a script tag.

```bash
curl "https://source.zoom.us/videosdk/zoom-video-2.3.12.min.js" -o public/js/zoom-video-sdk.min.js
```

```html
<script src="js/zoom-video-sdk.min.js"></script>
```